Nothing can be delivered to your private server until your side has dialed out on port 7844 and kept the link open. The cloudflared connector does that, connecting to Cloudflare edge servers called the tunnel edge. Afterward, Anthropic's back end passes each MCP request to the edge over outer mTLS. From there it moves down the existing link to cloudflared and then to `localhost:8080`, where Anthropic's proxy uses the hostname to choose the upstream MCP server. Answers retrace those hops backward. That sequence is the connection model of MCP tunnels on Claude Platform, currently in research preview.